**Q: While the user finishes something in their browser, can I stall Claude by returning `input_required` with nothing in it?**

No. On Model Context Protocol (MCP) specification version 2026-07-28, an `input_required` result with no `inputRequests` and no upload targets isn't a way to wait. Claude calls your server again at once, and each call uses up a round. A round is one `input_required` result plus the call that answers it. In a chat conversation you should keep to nine rounds per tool call, and past that the call can fail. If the person continued from a link request before finishing the work on your page, return a tool error (a result with `isError: true`) that says what is missing.